**`bareElicitationCapability` in a Claude Code MCP config entry**

`bareElicitationCapability` is the setting that Anthropic's changelog gives as the fix when an MCP server no longer connects after updating to Claude Code 2.1.287. That release added URL prompts from MCP servers on the 2025-11-25 protocol, which a server can use, for example, to have the user sign in. Add this to the affected server's MCP config entry:

```json
"bareElicitationCapability": true
```